An Owner on Claude for Teams or Claude for Enterprise may want Claude Code to deny `curl` commands and reads of `.env` and `secrets` files, switch off `bypassPermissions` mode, and restrict which permission rules from developers' own settings count. This JSON covers all three goals:

```json
{
  "permissions": {
    "deny": [
      "Bash(curl *)",
      "Read(./.env)",
      "Read(./.env.*)",
      "Read(./secrets/**)"
    ],
    "disableBypassPermissionsMode": "disable"
  },
  "allowManagedPermissionRulesOnly": true
}
```

Two gaps remain: a command written as `sh -c 'curl …'` is not caught, and the `Read` rules by themselves don't stop scripts or MCP servers from opening those files. The JSON is saved as the organization's server-managed settings.